**Minimum a Messages API request needs for Skills to work?**

Two things are needed to use Agent Skills on the Claude API. First, list every Skill you want in `container.skills`, giving each entry its `type` and `skill_id`. Second, include the code execution tool in the request. That tool is a prerequisite because Skills run inside its container.

The Claude API supports both kinds of Skill: the pre-built ones that Anthropic provides for document tasks, and custom ones that you create. They are used identically, so a custom Skill goes into `container.skills` with the same two fields as a pre-built one, and the code execution tool is required in either case.